# Worked Example: The `/auth` Handler of a Zoom App

After a user authorizes a Zoom App in the browser, Zoom redirects to the app's redirect URI with a `code` and a `state`. The backend then has four jobs: validate the state, exchange the code for tokens, get a deeplink, and redirect the user to the Zoom client. The Zoom Apps SDK OAuth reference, part of the partner-built Zoom plugin in Anthropic's knowledge-work-plugins repository, does all four in one route:

```javascript
app.get('/auth', async (req, res) => {
  const { code, state } = req.query;

  if (state !== req.session.state) {
    return res.status(403).send('Invalid state');
  }

  const tokenResponse = await axios.post('https://zoom.us/oauth/token', null, {
    params: {
      grant_type: 'authorization_code',
      code,
      redirect_uri: process.env.ZOOM_APP_REDIRECT_URI,
      code_verifier: req.session.codeVerifier
    },
    headers: {
      'Authorization': 'Basic ' + Buffer.from(
        `${process.env.ZOOM_APP_CLIENT_ID}:${process.env.ZOOM_APP_CLIENT_SECRET}`
      ).toString('base64')
    }
  });

  const { access_token, refresh_token, expires_in } = tokenResponse.data;
  req.session.tokens = { access_token, refresh_token, expires_at: Date.now() + expires_in * 1000 };

  const deeplink = await axios.post('https://api.zoom.us/v2/zoomapp/deeplink',
    { action: '' },
    { headers: { 'Authorization': `Bearer ${access_token}` } }
  );

  res.redirect(deeplink.data.deeplink);
});
```

The opening comparison is CSRF (cross-site request forgery) protection. When the returned `state` differs from `req.session.state`, the handler stops with HTTP 403 and the message "Invalid state".

Three environment variables supply the app's settings: `ZOOM_APP_CLIENT_ID` and `ZOOM_APP_CLIENT_SECRET` form the Basic header, and `ZOOM_APP_REDIRECT_URI` fills the `redirect_uri` parameter.

For expiry, the handler converts the token's lifetime into a point in time with `Date.now() + expires_in * 1000` and saves it as `expires_at`.

Authentication changes for the last request. The deeplink call to `https://api.zoom.us/v2/zoomapp/deeplink` uses a Bearer header with the access token and sends `{ action: '' }` as its body. The `deeplink` field of the response is the URL that opens the app in the Zoom client.